**Turning off Claude's longer reasoning in VS Code**

Complex problems can get extra reasoning time from Claude through a capability called extended thinking. If you want to work without it in the Claude Code VS Code extension, and the model you are using allows that, the control is in the command menu. Open that menu by typing `/` in the prompt box, find the switch named **Thinking**, and set it to off.